After limiting who can use Claude in her nonprofit's Slack channels, Grace goes looking for a second switch to cover private messages. She assumes volunteers could otherwise skip the channels and message Claude directly.

She doesn't need one for that purpose. The Claude Tag access toggle applies to channels and DMs alike. It is called **Restrict to your organization** on the Team plan and **Restrict to roles with Claude Tag access** on Enterprise, and an Owner sets it at **Claude's access > Channels > Slack**, on the **Advanced** tab under **Access**. With it on, the plan's account requirement holds whether a person writes in a channel or in a DM. The caveat for Team organizations is that the toggle doesn't always require sign-in in Slack Connect channels.